**Holdings have changed since the last run. Can Claude for Financial Advisors just refresh the saved portfolio it used before?**

Not if an earlier run's figures were read from that portfolio. The plugin's fund-health rules, in `partials/rules/fund-health.md`, tell Claude never to overwrite such a saved portfolio, never to update it, and never to write today's holdings into it. Claude is to save a new portfolio instead.

The stated reason is record-keeping: the saved portfolio is the record of what the earlier run's figures were computed against. That includes its fund health, the connected platform's finding about the holdings. Today's holdings therefore go into a separate, newly saved portfolio, and the older one stays as it was.